When a workload presents a Workload Identity Federation token to Claude Platform, the token acts as a non-human identity instead of as a person. The same identity type stands behind service account keys. To create one programmatically or manage existing ones, call the Admin API with an `org:admin` access token in the `authorization: Bearer` header, because no other credential is accepted there. This identity is the service account, recognizable by an ID of the form `svac_...`.